When a program run under Claude Code's Bash sandbox needs to write a cache or build output outside the folder you started in, you can grant it that folder. Choose carefully: a location on your `$PATH`, or one near shell startup files like `~/.bashrc`, would let a command drop a program that later executes unsandboxed. Linux and WSL2 users create the folder first. The grant itself is an entry in `sandbox.filesystem.allowWrite` in `~/.claude/settings.json`:

```json
{"sandbox": {"filesystem": {"allowWrite": ["~/.cache/my-tool", "/tmp/build"]}}}
```